**Updating a session's tools to replace its domain lists**

An update to a session's `tools` can change the domain lists of `web_search` and `web_fetch` in Claude Managed Agents (beta). The change is made on an idle session. Either kind of list can be changed this way: `allowed_domains`, the only hosts a tool can reach, or `blocked_domains`, the hosts it cannot reach. The new lists then apply to the rest of the session. The API validates them on the update, so the usual domain list rules still hold.